A Managed Agents deployment run either produces a session or fails to create one, and its record in the Claude API shows only one of those outcomes. Success gives a non-null `session_id`. Failure gives an object holding a `type`, for instance `"environment_archived_error"`, and a `message` describing the problem. The placeholder sample response showing both at once should not be taken as a real case, since only one is ever non-null. The failure object is the `error` field of each run from the beta List Deployment Runs endpoint (`GET /v1/deployment_runs`).